Simply listing a Claude Tag Bundle's plugins might come back `403`, with no error code to look up, in the beta Claude Tag API for Claude Enterprise organizations. The same can happen with the Bundle's repositories, domain entries, and credentials, whether you are reading or modifying them. Ask your Anthropic account team which Bundle change restrictions are in force if your organization encrypts with its own key, a setup called a customer-managed encryption key (CMEK).